**`recalc.py` usage**

`recalc.py` is a Python script included with the xlsx skill in the Excel demo agent of anthropics/claude-agent-sdk-demos. It uses LibreOffice to recalculate formulas. After the virtual environment is activated, the script takes a file as its first argument and an optional timeout in seconds as its second:

```bash
source .venv/bin/activate
python .claude/skills/xlsx/recalc.py <excel_file> [timeout_seconds]
```

This call processes the sample budget file with a 30-second timeout:

```bash
python .claude/skills/xlsx/recalc.py Budget_Tracker.csv 30
```